A technical writer uses Claude Code inside VS Code to edit documentation. The extension keeps proposing what she might ask next, and she finds the proposals distracting because she always arrives with her own request already in mind. So far she has simply ignored them.

These proposals are prompt suggestions, and the VS Code extension has a setting for them. Claude Code 2.1.326 (November 16, 2026) added `claudeCode.promptSuggestions`, a setting that turns prompt suggestions off.

She looks up `claudeCode.promptSuggestions` in her VS Code settings and uses it to switch the suggestions off. The setting was added for the VS Code extension specifically. If it does not appear when she searches for it, her extension may be older than 2.1.326, the release that introduced it.